**How do I turn on resumable responses in the Claude Messages API? And if another feature's docs tell me how to handle the same stop, which instructions win?**

The feature is called Resumable Messages. It is in beta, and you enable it with the beta header `resumption-2026-10-08`. It lets a turn that stopped be continued by a follow-up request, called a resuming request, that carries a resumption token from the earlier response.

On precedence: once a request enables Resumable Messages, its rules apply to that request, and they replace the steps that other features' documentation gives for the same stop. If another feature's guide describes its own procedure for that stop, follow the Resumable Messages procedure instead.